A follow-up request that refines a Common Room prospecting search should change the existing filters instead of launching a new search from scratch, and the first query should be built on the criteria the user initially gave. The Prospector usage guide of the partner-built Common Room plugin, found in anthropics/knowledge-work-plugins, gives Claude both instructions under the heading "Iterative Refinement".